**Failed last check** appears in the Claude Console when the most recent check of a customer-owned bucket in Enterprise Frontier Safeguards (beta) didn't pass. The Admin API has no `status.type` value by that name for an Amazon S3 bucket. The label is derived from two fields instead: `status.type` is `available` or `active`, and `healthy`, the field saying whether the latest check passed, is `false`.